**Import-time crash on `class StoredMessage(MessageParam)`**

> Anthropic Python SDK v2. I add an `id` key to messages by subclassing. It was fine on v1, and now it raises `TypeError`.

In v1, `anthropic.types.MessageParam` was a single `TypedDict`, which can be subclassed. In v2 it is a union of three role types, so subclassing it raises a `TypeError`. `BetaMessageParam` behaves the same way. Subclass the type for the role you need:

```python
class StoredMessage(UserMessageParam):
    id: str
```

Calling either union name also raises a `TypeError`, and a type checker flags the call. Replace such calls with an annotated dict:

```python
message: MessageParam = {"role": "user", "content": "Hello"}
```

Annotations such as `list[MessageParam]` keep working.